List Organization Rate Limits, the beta endpoint `GET /v1/organizations/rate_limits`, is reached on Claude Platform on AWS at the host `aws-external-anthropic.$AWS_REGION.api.aws`. The request is signed with SigV4 through curl's `--aws-sigv4` option, and the AWS access key ID and secret access key go in `--user`. Two further headers carry the session token (`x-amz-security-token`) and the workspace ID (`anthropic-workspace-id`).

```bash
curl https://aws-external-anthropic.$AWS_REGION.api.aws/v1/organizations/rate_limits \
    -H 'anthropic-version: 2026-10-21' \
    --aws-sigv4 "aws:amz:$AWS_REGION:aws-external-anthropic" \
    --user "$AWS_ACCESS_KEY_ID:$AWS_SECRET_ACCESS_KEY" \
    -H "x-amz-security-token: $AWS_SESSION_TOKEN" \
    -H "anthropic-workspace-id: $ANTHROPIC_AWS_WORKSPACE_ID"
```